**Finding a lawyer when handling a matter alone**

A person with no regular access to an attorney is pointed to the referral service run by the legal profession's regulator, described as the quickest place to begin. In England & Wales that means the SRA or Bar Standards Board, and in the US the state bar. For Scotland, Northern Ireland, Ireland, Canada and Australia it is the Law Society, and elsewhere the local equivalent. Initial consultations are said to be free or low-cost in many cases. Claude is told to give this advice during setup by the litigation-legal plugin's cold-start-interview skill in anthropics/claude-for-legal.